Sales, design and data engineering are among the areas in which a startup depends on tools. When Anthropic expanded its Claude Startups program for founders on October 6, 2026, it added a new group of member benefits for such tools, supplied by companies that build with Claude. Anthropic named this group of benefits the Claude Startup Stack.